**True or false: four claims about upgrading self-hosted Claude Managed Agents**

**"If agents lose web tools, the server always reports it."** False. When an `anthropic-messages` model gateway rejects web tools after an upgrade from 0.16.0 or earlier, the fix is to delete every `web_tools` setting. The server then refuses only the agents that name a web tool and leave it on. The remaining agents lose the tools with no error.

**"A gateway that rejects streaming can be kept."** True. Model calls from the new release can fail behind an `anthropic-messages` gateway that rejects streaming, again for upgrades from 0.16.0 or earlier. A server setting addresses it: give `inference.gateway.streaming` the value `false`.

**"`x_cost_center` and `x-cost-center` are separate custom headers."** False on release 0.20.0, which differs from 0.18.0 here. An underscore in an `inference.headers` name is read as a hyphen, so both entries mean `x-cost-center`. That is a repeated name, and the server won't start with one. Remove either entry and keep the other.

**"With `OTEL_LOGS_EXPORTER=otlp`, the server log stays on the server."** False on release 0.20.0. That value sends the server log to your OpenTelemetry collector, and lines in the log can identify people. The variable had no effect on 0.18.0, so a deployment that carries `otlp` forward begins exporting the log at the upgrade. Unset the variable if export isn't what you want.